# Troubleshooting: no `PostToolUseFailure` event after `interrupt()`

**Applies to:** the Python Agent SDK (`claude-agent-sdk`).

**Symptom.** Your application cancels a tool that is still running by calling `interrupt()`. You expect your `PostToolUseFailure` hook, the callback that runs when a tool execution fails, to report the cancellation with `is_interrupt` set, but the callback is never invoked.

**Cause.** This is the defined behavior. Stopping a running tool with `interrupt()` does not trigger `PostToolUseFailure`. The field name invites the confusion: `is_interrupt` is an optional boolean on `PostToolUseFailureHookInput` that is True when Claude Code received the failure as an abort, as opposed to an error that the tool itself reported.

**Fix.** Look for the interruption message in the tool result, which is where it is delivered after `interrupt()`. Keep the hook for the failures that do reach it, and use the flag to sort them:

```python
def classify_failure(hook_input: dict) -> str:
    kind = "abort" if hook_input.get("is_interrupt") else "failure"
    return f"{kind} in {hook_input['tool_name']}: {hook_input['error']}"
```

**What the hook input gives you when it does fire.** `tool_name` names the tool that failed, `tool_input` holds the parameters it was called with, `tool_use_id` identifies the tool use, and `error` is the error message as a string. Those four are required keys.

**Related symptom.** A `KeyError` on `duration_ms` has a simpler cause. That integer, the tool's execution time in milliseconds, is optional on `PostToolUseFailureHookInput` and equally optional on `PostToolUseHookInput`. Read it with `hook_input.get("duration_ms")`, and treat `is_interrupt` the same way.